"It shouldn't cite Wikipedia," says the owner of a history homework helper that runs on the Claude API. The developer adds a scoring rule that fails any answer linking to that site, and answers citing anonymous blogs keep passing.

The rule belongs to the eval's rubric, the criteria that a grader applies to each output. Each criterion should be generalized to the principle behind it. Here, "cites credible sources" replaces the hard-coded domain, so it covers the blogs as well as Wikipedia.

A second pass looks for overlap: no two criteria should score the same underlying thing twice. If the homework helper's rubric has both "cites credible sources" and "uses trustworthy references," one weak citation is penalized under both lines. The developer merges them into a single criterion.